Kofi has just joined a company whose MCP server gives Claude two tools, `find_available_rooms` and `book_room`. His first task is to spare teammates from retyping the meeting request, in which only the date ever differs. He copies the message into a Python function, replaces the date with a parameter named `day`, and marks the function as a prompt (a saved message the server offers) with the MCP Python SDK:

```python
@mcp.prompt()
def book_team_meeting(day: str) -> str:
    """Book the team meeting. Give the day as a date like 2027-03-01."""
    return (
        f"Find an available room for eight people at 9:00 a.m. on {day}. "
        "If no room is available at 9:00, try 10:00, then 11:00. "
        "Book the first room you find, "
        "and tell me which room and time you booked."
    )
```

The line `@mcp.prompt()` is what turns `book_team_meeting` into a prompt. A teammate picks it in Claude Code and supplies only the date.